Proving identity to the Claude API is possible without an API key, because the platform offers two further kinds of credential. One is an interactive login through OAuth, and the other is WIF, short for Workload Identity Federation. Counted together with API keys, they make up the three authentication options of Claude Platform.